# Triage flow: a VM Scale Set instance and the Anthropic token exchange

Use this flow when an Azure managed identity workload, such as a VM Scale Set instance, is first connected to the Claude API through Workload Identity Federation. The workload sends its Microsoft Entra token to `POST /v1/oauth/token`, where Anthropic checks it against a registered federation issuer and a federation rule.

**Step 1. Run the token fetch and exchange on the Azure resource itself.**

- A `200` whose `access_token` starts with `sk-ant-oat01-`, with `expires_in` in seconds, means the setup works. Stop here.
- A `401` `authentication_error` with the message `Authentication failed` means Anthropic refused the exchange. The response is opaque and gives no cause. Continue.

**Step 2. Read the deny reason.** The Claude Console records it on the authentication history page: `https://platform.claude.com/keys/workload-identity?tab=history`.

**Step 3. Decode the Entra token and test the four most common Azure-side causes.**

| Cause | Question to ask |
|---|---|
| Issuer mismatch | Is the registered `issuer_url` identical to `iss`? A v2.0 token has `https://login.microsoftonline.com/<TENANT_ID>/v2.0`, and any difference fails. |
| Token lifetime | Does the issuer's `max_jwt_lifetime_seconds` cover the span from `iat` to `exp`? |
| Audience mismatch | Is the rule's `audience` exactly the token's `aud`? For v2.0 tokens, that is the client ID of the app registration representing the Claude API audience. |
| Claim name mismatch | Does the token carry every claim that the rule matches on? |

**Step 4. Look at `ver` while the token is decoded.** It reads `1.0` or `2.0`, and the version changes claim names. A v1.0 token holds the client ID in `appid` and not in `azp`. A rule that matches on a claim missing from the token never passes.